An IT administrator at an architecture firm has been emailing a zip of brand files to every new hire so that Claude's decks look right. In Claude Desktop on third-party (3P), the brand can be shared once as an organization design system: she puts it in a plugin marketplace, such as a Git repository, with one plugin for each design system. The folder inside the plugin must be named exactly `design-system`.

```text
acme/brands                      your repository
  .claude-plugin/
    marketplace.json
  acme-design-system/            one plugin
    .claude-plugin/
      plugin.json
    design-system/               the design system folder
      README.md
      tokens.json
      tokens.css
      fonts/  assets/
```

`marketplace.json` belongs in `.claude-plugin/` at the repository root, while `plugin.json` belongs in the plugin's own `.claude-plugin/`. A plugin always has to include `tokens.css`. A second brand, say for events, gets a second plugin folder.